What should be the very first Zoom call in the code? A computer science student asks this while building a Flutter study-group app for a course project. His draft begins by trying to join a video session as soon as the screen opens.

According to the Zoom plugin, a partner-built Claude plugin in Anthropic's knowledge-work-plugins repository on GitHub, joining comes later. Its recommended workflow for Zoom Video SDK integrations in Flutter starts by initializing the SDK with an `InitConfig`, which the app passes to the initialization call:

```text
initSdk(initConfig)
```

Initialization is step one of six in that workflow. It comes before the app registers its event listeners, and before the app joins a session. To match the recommendation, the student moves `initSdk(initConfig)` to the start of his flow and places listener registration and then the join after it.